Following tag edits on Claude Enterprise chats takes a signal other than the chat's `updated_at` timestamp, which a tag change might leave untouched. The signal names changed tag keys only by `tkey_` ID and reveals neither key text nor values; key text comes from looking up the tag key by ID using an Enterprise Admin API key with the `read:project_tags` scope. In the Compliance API's Activity Feed, that signal is the `claude_chat_tags_updated` activity.